**Using existing AWS credentials to call Claude on Bedrock from Go**

A Go service whose credentials are available through the default AWS credential provider chain can call Claude on Amazon Bedrock's `bedrock-runtime` without passing keys in code. For US regional routing (CRIS) to Claude Opus 4.6, the `Model` field of `anthropic.MessageNewParams` gets the `us.` ID, and the params go to `client.Messages.New`.

```go
client := anthropic.NewClient(
	bedrock.WithLoadDefaultConfig(context.Background()),
)

message, _ := client.Messages.New(context.Background(), anthropic.MessageNewParams{
	Model:     "us.anthropic.claude-opus-4-6-v1", // Regional prefix
	MaxTokens: 256,
	Messages: []anthropic.MessageParam{
		anthropic.NewUserMessage(anthropic.NewTextBlock("Hello, world")),
	},
})
```

This model calls for an SDK release that predates API version `2026-10-21`. Import `github.com/anthropics/anthropic-sdk-go/bedrock` to get the client option used above, `WithLoadDefaultConfig`.